Create first, redirect second, delete last. A team running Claude Haiku 5.5 in Microsoft Foundry on Anthropic infrastructure that wants it on Azure infrastructure deploys the model's Hosted on Azure version, updates `model` to the new deployment's name, and removes the original only once traffic has shifted over. The reverse direction follows the same order. This sequence is how you migrate between the hosting options Hosted on Anthropic and Hosted on Azure.